**How to link articles the way /kb-article recommends**

The `/kb-article` skill belongs to the customer-support plugin in Anthropic's knowledge-work-plugins repository and drafts knowledge base articles. It distinguishes several article types: a how-to gives step-by-step instructions for a task, a troubleshooting article diagnoses and resolves a specific problem, an FAQ gives a quick answer to a common question, and a known issue article documents a bug or limitation with a workaround. These steps apply its linking best practices.

1. **Send troubleshooting readers to the setup steps.** The suggested wording is "For setup instructions, see [How to configure X]".
2. **Send how-to readers to the fixes.** In this direction the wording is "If you encounter errors, see [Troubleshooting X]". The skill asks for links both ways between these two article types.
3. **Point each FAQ toward a detailed article.** The model sentence is "For a full walkthrough, see [Guide to X]".
4. **Connect known issues to their workarounds.** The chain from problem to solution should stay short.
5. **Write internal links as relative links.** Within the knowledge base, relative links hold up through restructuring better than absolute URLs.
6. **Check for circular links.** When article A links to article B, B shouldn't link back to A unless both are genuinely useful entry points.

Step 6 has to be read with its exception. A return link is acceptable when each of the two articles is a genuinely useful entry point, and it is to be avoided when that condition isn't met.